A mobile developer opens two terminals in her project folder and runs Claude Code in both. The second one benefits from content that the first already processed. Later she commits, quits, relaunches a minute afterwards, and finds that the new session does not share that content.

Both outcomes follow from how Claude Code's prompt cache matches the prefix, the exact opening portion of a request. Sessions run in parallel in the same directory build matching prefixes, so they can read each other's cache.

Sequential sessions carry an extra condition. Claude Code takes a git status snapshot at startup, and each conversation includes the branch and recent commits from it. A later session shares the earlier prefix only when that snapshot matches. Her commit changed the recent commits, so the snapshots differed. Switching branches between sessions has the same effect.